Moving a stored note to a different path in a Claude Managed Agents (beta) memory store doesn't require deleting and recreating it. The note, called a memory, is addressed by its `mem_...` ID, and sending a new `path` renames it. Sending new `content` changes its text, and one request may carry both fields. UpdateMemory is the operation, and a rename alone looks like this:

```http
POST /v1/memory_stores/{memory_store_id}/memories/{memory_id}
anthropic-beta: agent-memory-2026-07-22

{"path": "..."}
```